When a week-ahead briefing from Claude Cowork should follow a person's own structure and voice, the fix is to place a sample they like in the working folder for Claude to match. When the goal is knowing which parts of the draft to check before the rest, a short addition to the prompt does it: "flag anything you're not confident about".